Rafael's admin tool prints "something went wrong" whenever refusing a connector fails, because it reads only the HTTP status. Two different failures both arrive as `400`, and he wants to tell them apart.

The Claude API's Deny Connector Request endpoint, `POST /v1/organizations/connector_requests/{directory_connector_id}/deny`, puts its specific code in `error.details.error_code` of the response body. There are four:

- `connector_request_approved`, HTTP 400
- `too_many_connector_requests`, HTTP 400
- `sandbox_egress_restricted`, HTTP 403
- `block_not_recorded`, HTTP 503

Rafael branches on that field and keeps a fallback case, since the endpoint can also return the general HTTP errors. A missing `anthropic-beta: ce-connectors-2026-09-16` header gives `404`. The endpoint is in the beta Connectors API, which is for Claude Enterprise organizations only and excludes Claude Platform (Claude Console) organizations and organizations with HIPAA readiness enabled.